The head of technology at a fintech firm has three wishes for the finance group in the Model Context Protocol (MCP) community: an opinion on how a rule should be read, a joint letter to a regulator, and help negotiating terms with a vendor.

None of the three is something the MCP Financial Services Interest Group (FSIG) does. Legal, regulatory and commercial advice or coordination is out of scope. That covers legal interpretation, regulatory policy positions, procurement, commercial terms, and engagement with regulators or industry bodies on their behalf. She needs to pursue those matters outside the group. What she can bring to FSIG is technical: shared MCP adoption and interoperability problems, her team's implementation experience, and use cases that the group can connect to existing protocol capabilities and community work.